Net income, EBITDA, FCF (free cash flow) and margins should rank Upside above Base and Base above Downside once a three-statement model has scenarios. That ordering is one audit test among four. The others confirm that changing the scenario toggle switches every statement, that the balance sheet balances whichever scenario is selected, and that cash ties out. Claude takes these "Scenario Audit Checks" from the 3-statement-model skill in Anthropic's GitHub repository anthropics/financial-services.